One conversation, two different app labels: a surveyor's firm sees this in its logs after an employee uploads a site plan from a desktop app and later asks a follow-up from a tablet. The developer suspects a bug.

The logs record Inference hooks frames, the requests Anthropic sends to a Claude Enterprise organization's AI security server for a verdict. What `source.client` describes depends on the frame. In prompt frames and tool call frames, it normally describes the app that sent the user's latest message. In a file frame, sent when **Check files** is on, it describes the app that uploaded the file. Differing values within a conversation are expected, so the developer stores the value per frame.

There is one further wrinkle. When a user controls a session on their computer from a phone, the value can be the computer's, such as `"cli"`.